A veterinary clinic's software team keeps rewriting the guidance that Claude uses to summarize appointment notes. Each rewrite rests on a hunch about what might be unclear, and nobody has looked at what Claude does with the files.

That guidance is packaged as an Agent Skill on Claude Platform: a main `SKILL.md` that Claude reads when the Skill becomes relevant, plus extra files that it reads as needed. Revisions to a Skill should come from observing how Claude navigates it in practice, not from assumptions. The team should watch real summarizing tasks for four signals:

- **Unexpected exploration paths:** files read in an order nobody anticipated.
- **Missed connections:** references to important files that Claude doesn't follow.
- **Overreliance on certain sections:** the same file read repeatedly.
- **Ignored content:** a bundled file that is never accessed.

Whichever signal appears tells the team what to change in the next revision.